**Q: New to this. When a customer finishes in my iOS app, I think the Zoom Contact Center SDK has a different "end" method for each kind of service instead of one shared call. True?**

True. Cleanup uses service-specific methods to end an engagement. The contact-center iOS lifecycle reference in the partner-built Zoom plugin, found in Anthropic's knowledge-work-plugins repository, names three:

- `endChat`
- `endVideo`
- `endScheduledCallback`

Beyond ending the engagement, the reference also mentions service `logout` and uninitialize patterns. These come with a condition: use them when the design of your flow needs them. The reference lists them as a separate cleanup item from the three end methods.